A host on the Claude Agent SDK for TypeScript that wants Claude Code to report whether a session is working, waiting or blocked has to opt in through an environment variable:

```bash
export CLAUDE_CODE_EMIT_SESSION_STATE_EVENTS=1
```

Once it is set, state reports appear as system messages. Two reports may name the same state, so the host should store the value as the current state rather than treat every arrival as a change. These reports use the subtype `"session_state_changed"` and the type `SDKSessionStateChangedMessage`.